**Is Claude ignoring my cached document? The response says `input_tokens: 50`, which is only the length of my question.**

That number doesn't mean the document was dropped. On the Claude API, `input_tokens` covers just the tokens after your last cache breakpoint. Tokens read from the prompt cache appear in `cache_read_input_tokens`, and tokens being written to it appear in `cache_creation_input_tokens`. Add all three for the whole input:

```text
total_input_tokens = cache_read_input_tokens + cache_creation_input_tokens + input_tokens
```

With a 200k-token cached document followed by a 50-token question, the total is 200,050 tokens even though `input_tokens` reads 50. A small value in that field is typical whenever a request includes cached content.